**Q: Contextual embeddings, BM25, reranking... honestly, aren't these three ways of doing the same thing? Why would anyone use more than one?**

They repair different weaknesses in a RAG (retrieval augmented generation) system, according to the Claude Cookbook guide "Enhancing RAG with contextual retrieval" (September 13, 2024). Contextual embeddings solve the "isolated chunk" problem: a piece split from a document may lack enough context, so relevant context is added before embedding. Hybrid search with BM25 catches keyword-specific queries that embeddings miss. Reranking applies more sophisticated relevance scoring to refine the final selection, using a slower but more accurate model on a smaller candidate set. On the guide's codebase evaluation, the rate of finding the correct chunk in the top 10 rose from 87% for baseline RAG to over 95% with contextual embeddings plus reranking.